Some rubric criteria fit only certain grades or subjects. Source range is required in social studies but not in ELA, and CGI-style number talk structures are required only in K-5 math. Material outside the stated condition does not fail such a criterion, because the criterion is simply skipped. The rubric CSVs in anthropics/k12-teacher-skills mark these cases with a non-empty value, like `ELA-Gr8+` or `K-5`, in the `Conditional` column.